Session endpoints in the Claude Platform Compliance API cover local sessions (run on users' machines), remote sessions (run in the cloud) and session messages. All of them paginate with an opaque `page` token, and none of them returns `has_more`. To fetch the following page, pass the previous response's `next_page` value as `page` without changing it. The loop is finished when `next_page` is `null`.